**AI as "an enabler"**

More meaningful work for teammates, faster and better decisions for leaders, and, increasingly, ways of showing up for customers that distinguish the company: these are the things one chief executive of a Claude customer said AI enables. "The way I think about AI is simple: it's an enabler," he said. The speaker was Dave Peacock, CEO of Advantage Solutions, a North American provider of retail solutions.